**Round trip between Claude Fable 5.1 and an older model**

A round trip on the Claude API runs a conversation on Claude Fable 5.1, then on an older model such as Claude Opus 5, then on Claude Fable 5.1 again. Nothing is lost, provided the client keeps the history intact. After the return, Claude Fable 5.1 reads every `thinking` block: those from before the switch, the older model's own, and those minted afterward. The other model's turn does not break the chain of Claude Fable 5.1 blocks. Sent to the older model, the same history drops exactly the Claude Fable 5.1 blocks and keeps that model's own.